An engineering manager named Daniel runs a team of six mobile developers and has one free afternoon slot next week for team learning. Before booking the room, he needs to know whether an introduction to Anthropic's terminal coding tool can fit into that slot, and whether there is any check at the end so people can see what stuck.

Claude Code 101, the introductory Claude Academy course on Claude Code, fits. It has 12 lessons and 1 quiz, and it takes 1.5 hours. A two-hour booking leaves Daniel thirty minutes for discussion after the team finishes. The quiz gives each developer a way to test their understanding. The lessons cover what Claude Code is, how it works, and the core workflows for getting real work done with it.